Before letting Claude Code edit his thesis analysis scripts, Jonas used to copy the folder by hand so he could go back. A labmate tells him Claude Code can restore earlier versions itself, but on the machine he inherited, someone has apparently switched that off.

The feature relies on file snapshots, which the `/rewind` command restores. The setting `fileCheckpointingEnabled` turns those snapshots off or on. Because it can go in any settings file, Jonas has four places to check: the user file `~/.claude/settings.json`, the project file `.claude/settings.json`, the local file `.claude/settings.local.json`, and the managed settings an organization deploys. He finds `fileCheckpointingEnabled` in the user file and turns the snapshots back on there.